Two property managers share an email agent that tracks repair requests. When one of them closes a request, the other's browser keeps showing it as open, so their developer added a timer that reloads the page every thirty seconds.

The timer is unnecessary in the design laid out by the UI State and Components Specification, part of the email-agent demo in anthropics/claude-agent-sdk-demos. UI state, meaning persistent structured data such as the request list, is stored in a database and accessed via HTTP endpoints. When it changes, the update is broadcast to all connected clients over WebSocket. Components, the React views that render state in the chat interface, re-render automatically when their state changes.

With the requests kept as UI state, closing one updates the stored data, the broadcast reaches both browsers, and each manager's list redraws without a reload.